**Troubleshooting: "I signed up for the Claude API and can't find my free credits"**

*Symptom.* You created a new account in the Claude Console, expected a starter balance or a "start trial" option, and found neither.

*Cause.* Nothing is broken. New Claude API accounts come with no complimentary credits. The API also has no free usage tier, and no trial exists that a user can activate alone.

*Check first: do you subscribe to a qualifying Claude plan?* Three plans, Max, Ultra, and Team, bundle API credits each month. Those credits are something you claim, so if you are on one of these plans and have not yet done so, claiming them is the fix and you don't need to buy anything to get started.

*If you have no such plan.* Add credits yourself on the Console's Billing page, found at `platform.claude.com/spending/billing`. A plan to spend $2 as a small test won't work, because credit purchases start at $5 USD.

*Don't be misled by the tier names.* The Start, Build, and Scale usage tiers describe rate limits, meaning how many requests you can make. Start is the entry-level tier for limits. It is not a free allowance, and standard tiers are charged at the regular per-model prices.

*Still unsure what you will be charged?* Pricing questions that remain after these checks go to support@anthropic.com. A message might say which plan you hold, if any, and what you expected to see on the Billing page.